The Personal Finance page in Claude presents a user's money through widgets covering spending, cash flow, accounts, subscriptions, upcoming bills, and short insights from Claude. Widgets can be added, edited, removed, and reordered. Questions can be typed on that page, picked from the suggested questions, or asked in a regular chat, for example "Where did my money go last month?" Personal Finance, which links financial accounts to Claude, is in beta on Pro, Max, and Ultra plans in the US only.